**Why a mobile-only rule in Inference hooks can miss phone users**

An AI security server rule keyed to `"mobile"` won't catch all phone activity. Someone steering a session on their computer from a phone may be reported with the computer's value, for example `"cli"`. A mobile app, like any other app, may also send no value or `null`, as can scheduled runs, scripts, and connection tests. Define a fallback policy for the missing case, and send values you've never seen down that same path. These cautions concern the `source.client` field of Inference hooks, the verdict feature limited to Claude Enterprise organizations.